A developer who wants a faster Claude Opus 5.5 agent on the Claude API, but finds that `low` effort loses too much score, has a middle option. In Anthropic's single-agent runs it took 1.2 to 3.2 times as long as `low` on the typical task, while scoring higher by 11.0 points on an internal physics set, 9.2 on DRACO (deep research) and 2.5 on Humanity's Last Exam. The option keeps effort at `medium` and shows the model elapsed time, using a sentence that time matters and a running clock.